Who removes the summarized messages, and where the summary sits, distinguishes two kinds of compaction in the Claude API. If the application deletes the old messages and puts the `compaction` block at the front of `messages`, it is using on-demand compaction, a beta enabled by the `compact-2026-09-04` header. If the block comes after the messages it covers and the API takes care of dropping them, the mechanism is threshold compaction.